**`mcp__<server>__<tool>`**

`mcp__<server>__<tool>` is the pattern Claude Code uses to name tools that come from MCP servers, the programs that give Claude tools to call. The name has the prefix `mcp`, the name the server was registered under, and the tool's own name, joined by double underscores. A `roll_dice` tool on a server registered as `quickstart` therefore becomes `mcp__quickstart__roll_dice`, which is the form passed to `--allowedTools`:

```bash
--allowedTools "mcp__quickstart__roll_dice"
```